**Q: Do I have to type a slash command every time I want the Flint plugin to change my website?**

No. Once you have authenticated, the Flint plugin from the Claude plugin marketplace accepts requests in two ways. You can ask conversationally, or you can call its skill directly with `/flint:edit-site`.

The listing for the Flint plugin shows both styles. This example invokes the skill by name and follows it with a plain-language request:

```
/flint:edit-site Add a pricing page with three tiers to my site
```

This one is simply a sentence:

```
Publish my site
```

In either form, you describe what you want, and Flint's AI website builder handles the design and implementation.